**Q: When should the wait tool first appear in `tools`? Turn one, or the turn where an async call actually starts?**

Turn one. With async tools on the Claude Messages API, the wait tool (the tool Claude calls to wait on async work) belongs in the first request, even if no async call happens until much later.

The reason is prompt caching. Adding the entry partway through changes `tools`, and a change to `tools` invalidates the cache. In a conversation where the first slow call comes at turn twenty, adding it then gives up the cache you had built. Adding or editing the wait tool entry later can also fail the prefix check for preserved thinking.